**My understanding is that Claude API document blocks in Go only take base64 PDFs. So I have to download a hosted PDF and encode it myself, right?**

No, that step is unnecessary for a PDF that lives at a URL. The Anthropic Go SDK's `anthropic.NewDocumentBlock` helper accepts other sources besides `Base64PDFSourceParam`. Use `URLPDFSourceParam` to point at a PDF by its address, and use `PlainTextSourceParam` when the document is plain text:

```go
// PDF at a URL
anthropic.NewDocumentBlock(anthropic.URLPDFSourceParam{URL: "https://example.com/report.pdf"})

// Plain text
anthropic.NewDocumentBlock(anthropic.PlainTextSourceParam{Data: "Meeting notes for Monday"})
```

Either block goes into `anthropic.NewUserMessage` next to a text block with your question. `MediaType` and `Type` are filled in automatically for these sources too.